Direct use by AI models is what separates one Fastmail API from the others, in Fastmail's telling. IMAP, CalDAV and CardDAV are designed for mail apps or calendar clients, while the API placed beside them is built for AI models. That API is the Fastmail MCP server in the Claude marketplace, which follows MCP, the open standard for connecting AI clients to external data and tools.